**Decision guide: a minor or a major upgrade of the Anthropic C# SDK**

A team that calls the Claude API from C# with the `Anthropic` package can update within its current major version or move to a new one. The deciding question is which API version the application should use. An API version applies to every Claude API request, and the C# SDK ties it to the major release: requests go out with the API version that was current when that major version shipped.

**Stay within the major version when you want the same API version.** A minor upgrade keeps requests on the API version already in use. The SDK treats backward compatibility seriously so that upgrades can be relied on to go smoothly. A minor release is still not guaranteed to be fully compatible. It may contain an incompatible change expected to leave the great majority of users unaffected in practice, or one to internals that are public but undocumented for outside use.

**Take a new major version when you need a newer API version.** Upgrading the major version is how an application on this SDK moves from one API version to the next.

| Goal | Action |
| --- | --- |
| Keep the current API version | Upgrade within the installed major version |
| Adopt a newer API version | Upgrade to a new major version |
| Start using `2026-10-21` | Upgrade to 13.0.0, the first release that uses it |

As an example, a service on a release older than 13.0.0 is asked to adopt `2026-10-21`. Minor updates on its existing major version will not meet that request, so the team schedules the move to 13.0.0.